Not every `budget_tokens` setting in a codebase should be removed. Some models have no other way to think in the Claude API: extended thinking, with its manually set budget, is the only kind they support. Code that targets them keeps the budget in place, and the path to adaptive thinking (`thinking: {type: "adaptive"}`) starts with switching to a more recent model. This describes Claude 4.5 and earlier models.